An on-call engineer wants her team's Zoom Team Chat bot to report both successful builds and service failures using one layout.

The message card reference in the partner-built Zoom plugin (in Anthropic's knowledge-work-plugins repository) gives sample build and error notification cards built the same way: a `head` title, a `section` holding a status message with a colored sidebar, a `fields` block of key-value details, and an `actions` row of buttons such as View Logs. The build card uses green (`#10b981`) and the error card uses red (`#ef4444`). A shortened error card:

```javascript
{
  "content": {
    "head": { "text": "⚠️ Service Alert" },
    "body": [
      { "type": "section", "sidebar_color": "#ef4444",
        "sections": [
          { "type": "message", "text": "Database connection failed" }
        ] },
      { "type": "fields",
        "items": [{ "key": "Service", "value": "api-prod" }] },
      { "type": "actions",
        "items": [
          { "text": "View Logs", "value": "logs", "style": "Primary" }
        ] }
    ]
  }
}
```